Four Claude organizations belong to a mining company, but the setup screens list only three. The absent one hosts an equipment-log assistant that site engineers rely on, and no message explains the gap. The developer wonders whether company-wide approval covers it anyway.

It doesn't. On Claude Platform, an organization can't use Enterprise Frontier Safeguards (EFS, in beta) until it's linked to the company in the Verification Portal, Anthropic's site for applying to programs. Each organization that needs EFS requires that link.

The setup prompts are where linking is offered. If they skip a needed organization and don't say why, the right move is to contact support at https://support.claude.com/en/articles/9015913-how-to-get-support. Linking is one of the choices that a company can't undo itself, so the developer should agree on the list of organizations with colleagues before starting.